# The supervisor behind Claude Code background sessions

A session that you start by running `claude` directly is tied to its terminal and ends when the terminal closes, unless you send it to the background. Sessions listed in agent view, the research-preview screen opened with `claude agents`, behave differently. Claude Code counts each of them as a background session, including one you are attached to right now.

The supervisor makes this possible. It is a background service that runs background sessions so they go on working after you close agent view or the terminal. Claude Code launches it the first time you open agent view or background a session. Every session is a separate Claude Code process under the supervisor, and all of them sign in with the stored credentials your interactive sessions use.

Whether a process stays up depends on what its session is doing.

*Active sessions keep their process.* This covers a session that is working, one paused on a permission prompt or another dialog, and one with a terminal attached. "Working" is broad: a running subagent, workflow, monitor or MCP task counts, and so does a pending session-scoped scheduled task such as a `/loop` wakeup.

*Idle sessions can lose theirs.* Once a session is finished or waiting for your next message and has gone unattached for an hour or more, the supervisor can stop its process to free resources. The conversation remains on disk, and attaching or replying resumes it where it left off. Pinning the session with `Ctrl+T` keeps the process running.

Updates are handled at the same level. After Claude Code auto-updates, the supervisor restarts itself onto the new version and moves idle sessions over in the background.